Dmitri pasted his tunnel's address, `https://tunnel.example.com/?key=abc`, into the MCP Inspector's environment so a remote MCP server could deliver events to him. The Inspector printed a warning and disregarded it.

`MCP_WEBHOOK_PUBLIC_ADDRESS` sets the public base URL of the Inspector's Events webhook receiver. The web backend ignores the value with a warning if it is not an absolute `http(s)` URL, or if it carries credentials, a query string or a fragment. Dmitri's `?key=abc` is a query string.

He has three ways to supply a clean address. He can correct the variable. He can pass the web-only `--webhook-public-address` flag, which wins over the variable:

```bash
mcp-inspector --web --webhook-public-address https://tunnel.example.com
```

Or, when the tunnel's URL changes mid-session, he can open **Client Settings → Webhook receiver**, which changes the address for the life of the process.